**Resuming requests and server-side fallback**

A resuming request is one that continues a paused turn with Resumable Messages (Claude API, beta header `resumption-2026-10-08`). It doesn't fall back, even when the turn uses server-side fallback. If Claude refuses a resuming request, start the turn again. When the turn had paused at `pause_turn`, it might be possible to retry on another model with a resumption token instead.